**Building, growing and reading the list: modes of the closing-checklist skill compared**

Anthropic's claude-for-legal repository contains a corporate-legal plugin whose closing-checklist skill tracks what an M&A deal must finish before closing. Two of its modes add items, and two act on items already there.

| | Mode 1: initialize | Mode 2: ingest |
|---|---|---|
| Starting material | The signed or near-final purchase agreement | Upstream diligence output, including the latest `deal-team-summary` in the deal folder |
| What becomes an item | Every condition precedent, every closing deliverable, every covenant with a pre-closing deadline | Findings that carry a pre-closing action |
| Main caution | Conditions precedent sit in different places from one agreement to the next, so Claude is told to read the real section headings | Claude is told to keep every field the upstream skill populated |

In Mode 1, each item cites the agreement section it came from. Mode 2 faces a different problem, because the same obligation can arrive more than once. It de-duplicates on counterparty plus action type and ignores the freeform item name, which keeps a consent and a release from one counterparty as two items. When two handoffs describe the same item, their fields are merged rather than overwritten, and a consent with a replacement-guaranty condition and a notice period appears with all three elements.

Mode 2 also reconciles the checklist against the exec-tier `deal-team-summary` brief and appends missing closing actions. The stated reason is that the brief can catch items, such as a §280G cleansing vote spanning several employment agreements or a composite consent package, that a mechanical read of separate extraction memos would miss.

Modes 3 and 4 are selected by the command's optional argument. An item ID with a status update triggers Mode 3, which updates that item. With no update supplied, Mode 4 reports blocking items, critical path and days to close.